**Q: I've written plenty of safety sections, but I want to match the template that comes with the clinical-trial-protocol skill in anthropics/healthcare. Which adverse event topics does it list, and is pregnancy among them?**

Pregnancy reporting is included, as the last item. Section 8.3 of `FDA-Clinical-Protocol-Template.md`, Adverse Events and Serious Adverse Events, has nine subsections:

- 8.3.1 Definition of Adverse Events (AE)
- 8.3.2 Definition of Serious Adverse Events (SAE)
- 8.3.3 Classification of an Adverse Event
- 8.3.4 Time Period and Frequency for Event Assessment and Follow-Up
- 8.3.5 Adverse Event Reporting
- 8.3.6 Serious Adverse Event Reporting
- 8.3.7 Reporting Events to Participants
- 8.3.8 Events of Special Interest
- 8.3.9 Reporting of Pregnancy

AEs and SAEs each have their own definition heading and their own reporting heading.